**The Convex plugin for Claude Code is only an MCP connection, right?**

No, MCP access is one of four things that the Convex plugin for Claude Code bundles. The plugin also ships with Convex skills, a subagent named convex-expert whose job is writing code, and a monitor for runtime errors. Convex, which makes this official plugin, packages all four together, so installing it adds the skills, the code-writing subagent and the error monitor alongside the MCP access. If you were comparing it with a bare MCP setup, those three additional pieces are the difference to weigh.